A public library system runs its self-checkout kiosks on C# and its catalog service on Java. A developer adding an agent to both copies a field name from a colleague's Python notebook and cannot find a matching member in either SDK.

The setting is the same everywhere: it chooses where an uploaded file appears in a Claude Managed Agents (beta) sandbox. Only the spelling follows the language. The notebook used the default form:

```python
{"type": "file", "file_id": file.id, "mount_path": "/data.csv"}
```

For the kiosks, the C# SDK spells it `MountPath`, as does Go. For the catalog service, the Java SDK spells it `mountPath`, as does PHP. Neighboring names shift too: C# and Go call the array `Resources` and the file reference `FileID`, Java writes `fileId`, and PHP writes `fileID`. In every language, the value `/data.csv` puts the file at `/mnt/session/uploads/data.csv`.